**Q: I turned on resumption and got a token back. Where does it go? And after a refusal, do I just retry the same model with it?**

The token goes inside the `resumption` object of your next request to the Claude API's beta Messages API (`POST /v1/messages`). Resumption is the option that pauses a turn at a limit so that a later request can continue it. Take the token from `stop_details.resumption` of the response you're continuing, and keep the type set to `enabled`:

```json
{
  "resumption": {
    "type": "enabled",
    "token": "<token from stop_details.resumption>"
  }
}
```

On your second question, no: after a refusal, the token is for another model. The `token` field exists only on the `enabled` form, since `{"type": "disabled"}`, the default, returns no token.